A junior lawyer at a software company has just received a report of gaps in the AI policy and is about to forward it to a wide distribution list. She pauses over a notice in italics at the top.

That notice belongs to the sweep report template of the policy-monitor skill, in the ai-governance-legal plugin (GitHub repository anthropics/claude-for-legal). It explains that the sweep is derived from AI Impact Assessments (AIAs), triage results and vendor AI reviews that carry the plugin's privilege/confidentiality marking, and that the sweep inherits that status.

The warning reads: "Distribute deliberately — forwarding gap findings outside the privilege circle can waive privilege on the underlying assessments." The stated risk therefore reaches beyond the report to the assessments that it was built from, so she decides who receives it before sending.